Academic standards in all 50 US states, together with the smaller learning competencies under each standard, are material that Claude can draw on in Claude for Teachers. Anthropic says this access comes through the Learning Commons connector. Claude for Teachers is the offering that Anthropic provides free to K-12 educators in the US once they are verified.